**I'm our Google Workspace admin and already approved Claude for Google Drive. Docs, Sheets, and Slides show up as separate connectors in Claude, so I need three more approvals, right?**

No. The Google Docs, Google Sheets, and Google Slides connectors are toggled separately inside Claude, but live editing (Claude changing a file in a pane beside the chat) uses the same Claude for Google Drive app on Google's side. You approve that app once, and no separate approval is needed for each file type. If your company is on a Claude Team or Enterprise plan, an Owner or Primary Owner must still enable connectors at the organization level before members can authenticate.